**I found a TypeScript sample for the Anthropic SDK. Should I hand-convert it to PHP?**

*The logic looks simple enough, and I've converted plenty of code between the two.*

Skip the conversion. Translating an Anthropic SDK example from one language into another isn't how to get exact syntax, and the SDKs do differ in form: beta agents are reached as `client.beta.agents` in TypeScript, `$client->beta->agents` in PHP and `client.beta().agents()` in Java. The target language's own repository has programs under `examples/` with the exact syntax, so start from `https://github.com/anthropics/anthropic-sdk-php`. That includes refusal fallbacks, with one exception: the Rust SDK repository has examples but none for refusal fallback.